An organization can have the HIPAA configuration for Claude Code (local mode) and Cowork (local mode) left off from the time that configuration launched, and in that case it stays off until it is applied. The Compliance API activity feed records that state as `org_hipaa_claude_code_cowork_restrictions_deferred`. Applying the HIPAA configuration to Claude Code (local mode) and Cowork (local mode) produces a different activity, `org_hipaa_claude_code_cowork_restrictions_enabled`. Filter `GET /v1/compliance/activities` on these values with `activity_types[]` to find either event.